**Commit pinning in `claude-community`**

`claude-community` is a community-tier plugin marketplace for Claude Code. Its catalog pins nearly every plugin entry to a commit SHA, the identifier of one specific commit. Where an entry is pinned, Claude Code refuses to install a different commit of that plugin. The pinning covers nearly every entry rather than all of them, and the refusal applies to the entries that carry a pin.